**Q: Why can't I get dynamic filtering on web search with my Azure-hosted Claude deployment in Foundry?**

Deployments hosted on Azure in Microsoft Foundry are limited to the basic versions of the two web tools: `web_search_20250305` for web search and `web_fetch_20250910` for web fetch. Because only those versions are supported, dynamic filtering, response inclusion, and cache bypass are all unavailable there. Requesting a later version of either tool on an Azure-hosted deployment produces a `400 Bad Request` error by design.

You have two choices. Stay on the basic versions, or create a deployment hosted on Anthropic, where the later tool versions are available, and pass its deployment name in the `model` parameter.